Anthropic's `k12-lesson-plan-creation` skill uses one structure for science lesson plans in all grade bands (K–2, 3–5, 6–8 and 9–12). It has seven sections, in this order: At a glance, Three-dimensional learning targets, Unit storyline context, Vocabulary, Anticipated student ideas & misconceptions, Lesson sequence, and If you adapt this lesson. The phases inside Lesson sequence are the part that follows the grade band.